**Q: Do the generated check files pull in a stylesheet or web fonts from somewhere?**

They do not. Anthropic's k12-check-for-understanding skill requires the student and teacher HTML files to render standalone: styles sit inline in a `<style>` block, with no external CSS, fonts or scripts.

Both files start from a shared base block, which sets a Georgia serif font:

```css
body{font-family:Georgia,serif;margin:40px auto;padding:0 24px;color:#1a1a1a}
```

The student file then adds `body{max-width:700px}` along with rules for the name line, response lines and printing. The teacher file adds `body{max-width:800px;background:#fafaf8}` plus rules for a meta grid, tables and colored callouts.